`IMeetingService` in the Zoom Windows Meeting SDK has twelve cross-platform children that are leaves, meaning nothing sits below them in the SDK's singleton tree. The Zoom plugin's singleton hierarchy guide, in Anthropic's knowledge-work-plugins repository, names them: `IMeetingAudioController`, `IMeetingShareController`, `IMeetingChatController`, `IMeetingRecordingController`, `IMeetingParticipantsController`, `IMeetingWaitingRoomController`, `IMeetingWebinarController`, `IMeetingRawArchivingController`, `IMeetingReminderController`, `IMeetingEncryptionController`, `IMeetingConfiguration` and `IListFactory`. The guide marks `IListFactory` as a utility.